**First try with Claude calling tools from code, and the response has two blocks that both look like tool calls. Which one is mine to answer?**

The `tool_use` block. In programmatic tool calling on the Claude API (code execution tool `code_execution_20260120` or later), the API pauses when Claude's code reaches a call to your tool and responds with `"stop_reason": "tool_use"` plus a `container` object. The `content` shows two related things. A `server_tool_use` block named `code_execution` holds the script in `input.code`; Claude runs that script in the sandboxed container. A `tool_use` block, such as `query_database` with `"id": "toolu_def456"`, is the pending call the script is waiting on.

Run your tool with that block's `input`, then send the result back along with the container's `id` so the code can continue.